Kenji exported the key his platform team sent him as `ANTHROPIC_API_KEY`, then started Claude Code. The variable is clearly present in his shell, yet he suspects the session is ignoring it.

His key belongs to the company's LLM gateway, the proxy between Claude Code and the model provider. To check his suspicion, he runs `/status`, which opens on the **Status** tab, and finds a line labelled `Unused API key`. That line means the session isn't using the key stored in `ANTHROPIC_API_KEY`.

Since the key in that variable is his gateway key, the fix is a Claude Code setting rather than another export. Kenji runs `/config` and turns on the **Use custom API key** option. He can then send any prompt; a normal reply from Claude with no error confirms that the gateway connection works.